**Unified Claude: what it is**

Unified Claude is Anthropic's experience that brings chat and Claude Cowork together. With unified Claude, members of an organization no longer choose between chat and Claude Cowork. The change applies on three platforms: web, desktop, and mobile. Anthropic's Claude changelog describes it in an entry for IT staff and admins, which announces that unified Claude is on by default for eligible existing Claude Enterprise organizations.